Keeping a growing `messages` array and resending it each turn is part of running your own agent loop on the Messages API. That bookkeeping goes away when the history lives on the server and the client only exchanges events with it. In the Claude Managed Agents beta, the resource that holds the history this way is the session.